**Q: I'm new to the Anthropic Terraform provider and I see two workspace resources. Why is there one with "beta" in its name?**

Both types manage the same thing. In the Anthropic Terraform provider, which is itself in public beta, `anthropic_beta_workspace` manages the same workspace that `anthropic_workspace` does, but it also exposes the arguments that are still in beta. What it adds is `inference_data_privacy`, the argument that attaches External Storage to the workspace. If you need that argument, use the beta type. Whichever you choose, manage any given workspace with only one of the two types. A single workspace should not be declared as both an `anthropic_workspace` and an `anthropic_beta_workspace`.